**We already have a homegrown file-editing tool for our Claude API coding agent. If I have to execute `text_editor` myself anyway, what would switching gain us?**

Reliability on the model's side. `text_editor` is one of the Anthropic-schema tools, along with `memory`, `bash`, `computer` and `browser`: Anthropic publishes the schema and your application runs the operation. These schemas are trained-in. Claude has been optimized on thousands of successful trajectories that use these exact tool signatures.

As a result, Claude calls them more reliably and recovers from errors more gracefully than it would with a custom tool that does the same thing. You are right that the execution work stays with you. What changes is that the interface becomes the one the model already expects.